Marisol runs a small catering company and keeps her sales in HubSpot. Before she lets an assistant touch her records, she wants to see a clean run: a customer emails, and the conversation ends up on the right sale.

The crm-autopilot skill in Anthropic's small-business plugin, in the GitHub repository anthropics/knowledge-work-plugins, includes that walkthrough at `small-business/skills/crm-autopilot/reference/examples/log-email-happy-path.md`. It is a worked "happy path" scenario, meaning the case where nothing gets in the way: the contact already exists, the deal resolves unambiguously, and the activity logs cleanly.

The data is made up. A thread titled "Acme Q2 pricing follow-up" runs between the user and `sarah.lin@acme.com`, an existing HubSpot contact associated to exactly one open deal, "Acme Q2 Expansion." The user says "Add this thread to the deal," and the skill logs the email to that deal.